**Download Code Artifact Version Content with curl**

Download Code Artifact Version Content, an endpoint of Anthropic's Compliance API, streams one version of a Code Artifact. In the curl request below, the shell variables `$ARTIFACT_ID` and `$VERSION_ID` fill the two path parameters. The request sets `anthropic-version: 2026-10-21` and sends the Compliance API key, held in `$ANTHROPIC_COMPLIANCE_API_KEY`, as a Bearer token in the `Authorization` header.

```bash
curl https://api.anthropic.com/v1/compliance/apps/code/artifacts/$ARTIFACT_ID/versions/$VERSION_ID \
    -H 'anthropic-version: 2026-10-21' \
    -H "Authorization: Bearer $ANTHROPIC_COMPLIANCE_API_KEY"
```